LiteLLM is the proxy that Delivery Hero placed in front of Google Cloud when it centralized access to AI models. Google Cloud hosts Claude and other models as a managed service, and the proxy let Delivery Hero route engineers to the best available models whichever coding tools they preferred. Rodrigue Schäfer, the company's Vice President of Platform, said in a Claude case study: "This combination lets us move forward with the newest models. Otherwise, we might need to wait several months."